Seeing scenarios and ripple effects before committing to a roadmap lets a team review a plan's consequences while the plan is still open. A plugin in the Claude marketplace lists this kind of planning as its products and roadmaps capability for product, engineering and go-to-market teams. The plugin is Dragonboat, and the description is its listing's own.